**`--color` and `--no-color` in the `ant` CLI**

`--color` turns colored output on and `--no-color` turns it off in `ant`, the Claude API's command-line tool. Without either flag, standard output is colored only when it goes to a terminal. Both flags override the `NO_COLOR` environment variable. Neither one overrides `FORCE_COLOR`, so that variable keeps its effect even when a color flag is passed.